**Two ways to get adaptive thinking when moving to a newer Claude model**

To have thinking work after moving a conversation onto a model with preserved thinking, such as Claude Opus 5.5 or Claude Sonnet 5.6, either drop the `thinking` parameter from the request or set it explicitly:

```text
thinking: {"type": "adaptive"}
```

Both give adaptive thinking on these models. What fails is carrying over the old model's `thinking: {"type": "enabled"}`, which these models refuse with a 400 error.